**Replacing a manual MCP entry with a claude.ai connector**

A server entry you added yourself in Claude Code can hide a claude.ai connector that uses the same URL. For an Anthropic-hosted Model Context Protocol (MCP) host such as `gmail.mcp.claude.com`, the order therefore matters: run `claude mcp remove <name>` before anything else. Next, sign in to claude.ai with the account that Claude Code uses and connect the service at claude.ai/customize/connectors (Settings → Connectors). With a claude.ai subscription login active, Claude Code picks the connector up automatically. These steps resolve the error "is Anthropic-hosted and doesn't support local OAuth".